**Q: Jamf's Claude Cowork self-evaluation takes an engineer 45 minutes, yes? And what comes out at the end?**

The 45-minute figure describes something else: Jamf's Nick Benyo said the skill took under 45 minutes to build. A typical session for an engineer using it runs 60 to 90 minutes, with a visible checklist tracking progress along the way. The skill, which turns Jamf's performance review spreadsheet into a guided conversation, produces two things when the session ends. One is a file the engineer can review and paste back into the original spreadsheet. The other is a summary report containing a level assessment and a development plan.